**Omitting `subject_prefix` from an Okta federation rule**

`subject_prefix` is the field in a federation rule's `match` block that matches the token's `sub` claim, which for an Okta service app is its Client ID. Leaving it out is risky in Workload Identity Federation for the Claude API. Service apps under one Okta authorization server all have the same issuer, so a rule without the field matches all of them. Any team that can register a service app on that server could then get a federated Anthropic token.